Naming Anthropic's API address in the organization's server-managed settings is one way to get Claude Code accepting prompts again. Removing the helper from the machine's policy is a second, and keeping the helper in effect together with its API address is a third. Each of these fixes addresses one refusal, found in v2.1.314 or later: the one that affects sessions on a saved claude.ai login when server-managed settings are selected and the `apiKeyHelper` in the machine's MDM policy or managed settings file goes unused.